**Appointing a tenant administrator in Claude for Government**

Promoting someone to tenant administrator stopped depending on the Owner role in Claude for Government release 2026.11.19.1, so any active member could be chosen directly by an existing tenant administrator. A tenant that hasn't yet connected single sign-on also gained the option of naming the new administrator by email address, an option that lasts until the connection is made. Direct promotion of an active member happens on the tenant portal's **Admins** page.